**How do I pull only file uploads and new chats since April 1 from the Compliance API Activity Feed?**

Repeat `activity_types[]` once for each value and add a lower time bound:

```bash
curl --fail-with-body -sS -G \
  "https://api.anthropic.com/v1/compliance/activities" \
  --data-urlencode "activity_types[]=claude_file_uploaded" \
  --data-urlencode "activity_types[]=claude_chat_created" \
  --data-urlencode "created_at.gte=2026-04-01T00:00:00Z" \
  -H "x-api-key: $ANTHROPIC_COMPLIANCE_ACCESS_KEY" \
  -H "anthropic-version: 2026-10-21"
```

The same array-bracket syntax applies to `actor_ids[]`, which filters by who acted, and `organization_ids[]`, which filters by organization. Time windows use four dotted sub-parameters: `created_at.gte`, `created_at.gt`, `created_at.lte`, and `created_at.lt`. The feed produces hundreds of distinct activity types, and the API reference lists every value that `activity_types[]` accepts.